**The `Read` denial on the service directory**

By default, `scheduled_review.py` denies itself `Read` access to its service directory, the folder it runs from. The script is the Claude Cookbook's scheduled repository reviewer on the Python Claude Agent SDK, and the recipe stores the API key in that folder in `reviewer.env`. The denial keeps the key file out of any finding that the reviewer reports. It has a side effect: a repository located inside the service directory would be unreadable too, leaving the review blind. The script refuses that layout outright.